**Helping the model understand a linked MCP resource**

*My MCP tool returns links to files with cryptic names. Can I tell the LLM what each one actually is?*

Fill in `description`. In the Model Context Protocol 2026-07-28 schema, this optional `ResourceLink` field says what the resource represents. Clients can use it to improve the LLM's understanding of the available resources, so think of it as a "hint" to the model.

```json
{
  "type": "resource_link",
  "uri": "file:///project/src/main.rs",
  "name": "main.rs",
  "description": "Primary application entry point",
  "mimeType": "text/x-rust"
}
```

Here the name `main.rs` identifies the file, while the description explains its role. The field is something clients can use, and a link without it remains valid.